**Keeping `claude -p` running when `~/.claude.json` is damaged**

A non-interactive Claude Code run started with `claude -p` can recover from a damaged `~/.claude.json` by bringing back a backup copy and continuing. Whatever changed after that backup does not survive the restore. From Claude Code v2.1.348 onward, the switch for this recovery is the environment variable `CLAUDE_CODE_RESTORE_CONFIG_FROM_BACKUP=1`. Placing it under the `env` key of a `settings.json` file has no effect, because Claude Code disregards it there.